A student teacher opens a Word lesson plan and expects every tip and reminder to sit in a highlighted box. Instead, most of each phase reads as ordinary script, and she asks her mentor whether something went missing.

Nothing did. On the Word path of the `k12-lesson-plan-creation` skill (anthropics/k12-teacher-skills), where the `lesson.json` content file is rendered as Word documents, a `callout` marks only the few moments a teacher must not miss. A lesson phase therefore reads as plain script with at most one or two callouts. Teacher asides, such as watch-fors and confer prompts, go in `labeled` or `instructions` blocks:

```json
{"type": "labeled", "label": "Watch for", "text": "Students adding the denominators."}
```

The standard also appears sparingly. It is quoted verbatim once, in the target-standard callout, which is assembled from the file's `shared` block of registered content.